**Will monitoring catch missing progress text after the move to Claude Opus 5.6?**

*We alert on API failures. Our apps currently run on Claude Opus 5 and Claude Sonnet 5.5.*

Error alerts won't fire for this, because no error occurs. Claude Opus 5.6 returns empty `thinking` blocks by default, which hides progress updates (text between tool calls longer than a sentence or two), so an interface might just stop showing them.

Both of your apps could be exposed:

- Claude Opus 5, like Claude Opus 4.8, 4.7, 4.6, 4.5, 4.1 and Claude Sonnet 5, returns all text between tool calls in `text` blocks.
- Claude Sonnet 5.5 with the `between_tools` thinking type returns a summary in each progress update.

Check the screens themselves after switching, and set the `display` field of `thinking` where you want summaries.